Clicking **Test setup** remains the Claude Console user's job even when someone else does the AWS work. This button in the **Connect storage** dialog checks an Amazon S3 setup for customer-owned storage, part of Enterprise Frontier Safeguards (beta). The Console user takes the setup file and its commands from the dialog, sends both to the person who will run them in AWS, waits until that person has finished, and then starts the test.